# Briefing: the Code with Claude session on Claude and AWS

"AI with Claude on AWS: From Code to Orchestration" was a session at Code with Claude, listed on claude.com. Its description set a length of 45 minutes and addressed participants as the people doing the work.

## What the description said participants would do

The session description named three activities, in this order:

1. **Set up the tool.** Participants would stand up Claude Code in Amazon Bedrock. Bedrock was the platform on which the session's environment was to run.
2. **Teach it team conventions.** Participants would use CLAUDE.md for this step. In the session, CLAUDE.md was the means of teaching Claude Code a team's conventions.
3. **Capture routine work.** Participants would turn their everyday workflows into agent skills, which the description called reusable.

## The stated outcome

The description closed with a promise about the result: "You'll leave with a working, team-tuned agentic dev environment on Bedrock." In that sentence, "dev" is short for development and "Bedrock" refers to Amazon Bedrock. The wording is the session description's own statement of its aim, made in the future tense, and it is not a report of what attendees achieved.

All three activities and the finished environment were meant to fit within the same 45 minutes. The session's page on claude.com also carries a "Watch recording" prompt.